**Reporting Claude Code usage by group after a mid-session change**

Suppose a developer moves to another group while a Claude Code terminal session, signed in through the Claude apps gateway, is still running. A dashboard that reads the OTLP resource keeps showing the earlier groups until the developer restarts Claude Code. One that reads individual metric data points or events shows the new groups for usage following the next silent refresh. For that reason, aggregate on the per-data-point or per-event copy of the `user.groups` attribute.